Tracking an organization's Claude Code remote control changes through the Claude Compliance API means matching two update types, because the setting itself and its auto-enable default are reported separately. Both use true, false or null for the old value (`previous_value`) and the new value (`current_value`). In the results of `GET /v1/compliance/activities`, open the `updates` of each `ClaudeOrganizationSettingsUpdated` activity. The auto-enable default is under `"claude_code_remote_control_default_enabled"`, while the remote control setting proper is under `"claude_code_remote_control_enabled"`.